An indie studio's playtesting agent launches long automated game sessions through a tool. The developer's workaround has two parts: have the tool function report "still running" right away, and let Claude check back later. The agent is built on the Claude SDK tool runner (beta), which executes tool calls and sends back results on its own.

Both parts belong to async tools, a Messages API feature that lets Claude keep working while a slow tool runs, and the runner supports neither. A tool function under the runner can't return a result saying that the tool is still running. The feature also has a wait tool, and the runner answers a call to it with its error for an unknown tool, such as:

```
Error: Tool 'wait' not found
```

With the runner, Claude waits for each result. Using async tools requires the studio to write the loop itself.